**I keep tweaking my prompts and can't tell whether they're getting better. Does any part of Claude with Amazon Bedrock on Claude Academy teach how to test them?**

The section you want is "Prompt evaluations". An eval, short for evaluation, is a test of how well a prompt performs. The section introduces prompt evaluation, walks through a typical eval workflow, and then covers generating test datasets and running the eval. It finishes with two lessons on grading, one on model based grading and one on code based grading.

A 5-minute quiz closes the section, and it is Quiz 2 of 8 in the course. In Claude with Amazon Bedrock, this material sits after "Working with the API" and just before "Prompt engineering".